# Decision guide: what exactly needs protecting, the store or the file?

With Claude Managed Agents (beta) on a self-hosted environment, a memory store exists in two places: the store itself, and the copy that your worker downloads to the store's `mount_path` under `/mnt/memory/`. Decide which of the two must stay intact, then pick the measure that fits.

**If only the store must stay intact,** attach it with `access: "read_only"` and stop there. The worker sends nothing from that directory upstream, and the agent's `write` and `edit` tools decline to modify files in it. The agent can keep `bash`. A command such as this one can still alter the file on disk, yet the store never receives the change:

```bash
echo "prefers short answers" >> /mnt/memory/user-preferences/notes.md
```

The same holds for custom tools and MCP servers served from the sandbox: they are not stopped locally, and their edits go no further than the local copy.

**If the agent must also read an untouched copy,** remove every other way of writing to the disk. Disable the `bash` tool for that agent, and give it no custom tool or MCP server that writes to the sandbox's filesystem.

**If you are considering a read-only volume at the store's path,** reject that option. Mounting a volume places a directory at the path, and the worker expects to create that directory itself. When it finds anything already there, it fails the work item.

| Goal | Measure |
| --- | --- |
| Store unchanged | `access: "read_only"` |
| Store and local copy unchanged | `access: "read_only"`, `bash` disabled, no custom tools or MCP servers that write to the filesystem |
| Any goal | Never a read-only volume at `mount_path` |